The Inspector V2 Working Group charter, which governs the Model Context Protocol (MCP) community group building the redesigned MCP inspector, was adopted in its initial form on 2026-04-11. The charter's changelog recorded the reason as SEP-2149 compliance and named Cliff Hall, a Co-Lead of the group from Futurescale, as the author of that first version.